Why did subscriptions drop last quarter? A magazine publisher knows that a question like this rarely yields to one lookup. Someone has to look around in the data, check what turns up, dig further and then chart the result. She wonders whether an AI assistant connected to her company's MotherDuck data warehouse is meant to work that way or only fetch a single answer.

The MotherDuck listing in the Claude marketplace describes the first approach. With the integration, it says, "Your AI assistant acts like a data analyst, exploring, validating, analyzing, and visualizing data iteratively to answer your questions." The listing names four activities and says they happen iteratively, in repeated rounds. To use it, she adds MotherDuck to Claude from the listing and asks her subscription question in natural language.